Someone who wants Cerebrium's official agent skills in Claude, together with a hosted docs MCP (Model Context Protocol) for Cerebrium documentation, can get both from a single entry in the Claude marketplace. That entry is the plugin named Cerebrium Skills, and its page is found at claude.com/marketplace/plugins/cerebrium-skills, where the skills are described as official.